Coverage of a risk detection check in self-hosted Claude Managed Agents has limits. The check sends new or changed sessions to Claude for review, but it skips very large sessions. For the sessions it does review, the model, Claude Haiku 5.5, can be wrong in two directions: it can miss risky behavior, and it can flag a session by mistake.